**`WEATHER_TOOL_ANNOTATIONS` in the Ruby MCP weather server**

`WEATHER_TOOL_ANNOTATIONS` is a frozen hash in the Ruby Model Context Protocol (MCP) weather tutorial that holds the annotation hints shared by both tools, `get_alerts` and `get_forecast`. Each tool only reads data, and it reads from an outside service, the National Weather Service (NWS) API.

```ruby
WEATHER_TOOL_ANNOTATIONS = {
  read_only_hint: true,
  destructive_hint: false,
  idempotent_hint: true,
  open_world_hint: true
}.freeze
```

A tool class applies the hash with `annotations(**WEATHER_TOOL_ANNOTATIONS)`.